The self-hosted Agent Proxy is a proxy that you run in your own network to add saved credentials to the requests made by Claude Code sessions in a self-hosted environment. It is a recommended part of self-hosting, alongside the required environment, runner, and session. Use one by default unless its limits rule it out. The proxy is in public beta, needs Claude Tag, and sends request details to Anthropic. Self-hosted environments themselves are a public beta for Team and Enterprise plans.